**Noticing new plugins, repositories or instructions on a Bundle**

When someone adds a plugin to a Claude Tag Bundle, alters its repositories or rewrites its instructions, the Activity Feed uses one event type for all three: `ccr_agent_proxy_profile_updated`. To narrow results to a single Bundle, compare that Bundle's `id` with a field found on `ccr_agent_proxy_` events, allowing that some replaced-secret events lack it. The field is `profile_id`.